The deploy job for a sports highlights app works on an engineer's machine but halts on the shared build runner. The AWS credentials and the account number are correct in both places. One difference turns up: the runner injects an Amazon Bedrock API key into every job for an unrelated test suite.

That key is the cause. Claude Managed Agents doesn't accept an Amazon Bedrock API key, so the Anthropic Terraform provider, when configured with `platform = "bedrock"`, stops if the `AWS_BEARER_TOKEN_BEDROCK` environment variable is set. The fix is to clear the variable in the job before Terraform starts:

```bash
unset AWS_BEARER_TOKEN_BEDROCK
terraform apply
```

For Claude Managed Agents on Amazon Bedrock, the provider signs requests with AWS credentials from the default AWS credential provider chain or from the profile in `aws_profile`. Those credentials must belong to the account in `aws_account_id`.